The august connector for Claude offers three ways to do research with digital twins, which are models of a company's users that august trains on the company's data. A person can interview a twin one-on-one, run a full focus group, or send a survey to a whole segment of twins. All three happen directly in Claude.